**Personal Finance in Claude after a paid plan ends**

Personal Finance in Claude can't be opened once the user's paid plan has ended. The end of the plan doesn't disconnect anything, though: linked banks stay linked until the user unlinks them. Someone cancelling a Pro, Max, or Ultra subscription who doesn't plan to come back should therefore unlink their banks before the plan ends.